# Design note: the life of an identity token for a Claude Tag gateway

Claude Tag calls a gateway, a service you run in front of your internal systems, with a signed identity token instead of a stored credential. The token names your organization and the agent making the request, which is Claude's identity in one Slack channel.

**The audience is set at registration.** An organization Owner, or an admin with full Claude Tag management permission, goes to **Federated agent access** under **Claude Tag** in admin settings and clicks **Connect a gateway** in **Gateways**. The value entered in **Gateway address** becomes the token's audience. It must be the host only, lowercase, and start with `https://`, such as `https://gateway.example.com`.

**Only agent sessions qualify.** Gateways, like other federated connections, work in agent sessions such as a Slack channel. A personal session, for instance a direct message with `@Claude`, runs under one person's own account. Its request fails with HTTP 403 and a reason starting `request blocked: federated connections work only in agent sessions`. Testing therefore belongs in a new thread in a Slack channel where the connection applies.

**The token is attached outside the sandbox.** Agent Proxy is the component that adds it, at the network boundary. The gateway receives it as a JSON Web Token in the `Authorization: Bearer` header.

**Removal stops use immediately but doesn't cancel issued tokens.** To disconnect, click **Remove** in the gateway's row of the **Gateways** table and confirm with **Remove gateway**. Claude stops using the gateway at once. Any token issued before that moment remains valid until its expiry, which comes within 10 minutes, since tokens expire 10 minutes after they're issued.